A crossword-puzzle studio uses agents to verify clues, and a check usually needs only a little of any page. The agents keep pulling in very long encyclopedia articles, and a line in each prompt asking them to skim is tedious to maintain across a dozen agents.

One server setting replaces those lines. On self-hosted Claude Managed Agents, `web_tools.max_content_tokens` limits how many tokens of each fetched page the model reads, and it applies to every agent on the server. The operator adds it to the settings file, gives it a limit counted in tokens, and applies the change.

Adding the setting also turns on the web tools, `web_search` and `web_fetch`, if they were off. The server refuses to save an agent that conflicts with the limit, and an existing agent that conflicts must be updated before sessions are started with it.